Web Account Manager (WAM) is the OS identity broker on Windows 10 and later, meaning the built-in Microsoft sign-in component that Claude Desktop on 3P uses for a brokered Microsoft Entra ID sign-in. WAM's events are recorded outside the Claude Desktop app, in Event Viewer. To read them, open Event Viewer and go to **Applications and Services Logs → Microsoft → Windows → AAD → Operational**. This location applies to Windows only; on macOS the broker's diagnostics go to the unified log.